Anthropic's 10-problem BrowseComp comparison of the orchestrator strategy on the Claude Platform rests on a selected set. The delegated configuration was a Claude Fable 5 orchestrator passing work to one Claude Sonnet 5 worker. From a 26-problem slice of the browsing benchmark, a problem was kept only if that configuration was right in all 5 runs and Claude Fable 5 alone was right in both archived runs. The 50 delegated runs reported are the selection runs themselves. Only Fable 5 alone was run again on the ten, and it was right in 68 of its 70 runs, archived and new.